**Q: One of my MCP tools is slow, and its tool result in the Python Agent SDK contains only placeholder text. Did the real result get lost?**

It wasn't lost. The Claude Code CLI can move a long MCP tool call to the background, and when it does, the tool result for that call holds nothing but a placeholder. The actual result arrives in a `TaskNotificationMessage`, the message the SDK emits when a background task completes, fails, or is stopped.

To connect the notification to the call that started it, compare its `tool_use_id` with the ID of the call you are waiting on:

```python
if isinstance(message, TaskNotificationMessage):
    if message.tool_use_id == pending_call_id:
        print(message.status, message.summary)
```

Here `pending_call_id` is your own variable, saved when the call was made.